USD 550 plus USD 480 equals USD 1,030, and that sum is why one sample contractor needs a Form 1099-NEC for 2024 even though each payment channel shows him below USD 600. QuickBooks holds the larger amount and PayPal the smaller; the note on his row reads "Combined > USD 600; flagged." Bob Nguyen's case shows how the year-end 1099 worked example for tax-season-organizer, a skill in Anthropic's Small Business plugin, applies its threshold to totals summed over all payment sources.